**Q: How does a platform client in the Anthropic Python SDK, such as `AnthropicAWS`, keep its authentication when it is copied?**

Each platform client overrides `copy()` for that purpose. CLAUDE.md in anthropics/anthropic-sdk-python describes three parts: the client overrides `copy()`, it sets the alias shown below, and it builds the copy with `self.__class__(...)`.

```python
with_options = copy
```

Building the copy with `super().copy(...)` does the same thing, and that is the form `AnthropicAWS` uses. This arrangement is how the client's own auth survives a copy. The guide adds a reminder for contributors: a new platform client needs the same treatment, and so does a new constructor argument on an existing one.